The apply-to-Anthropic route for zero data retention (ZDR) on Covered Models is the one a Claude Platform vendor follows after Anthropic says its customers, known as end customers, apply directly. The vendor's part is to send each end customer an enrollment link. From that link, the end customer applies in the Verification Portal at portal.anthropic.com. Anthropic reviews every application, and a review can take several weeks. Vendors that check and mark end customers themselves use a different route.